**Going through my upgrade checklist for Claude Haiku 5.5. My ticket router sends one message, reads the label that comes back and throws the exchange away. Is there any work for me on the rule about thinking blocks and accounts?**

No, you can cross that item off. The rule is that thinking blocks from Claude Haiku 5.5 (the content blocks of type `thinking` that a response can start with) work only in the account that produced them or in an account linked to it. It matters only to applications that store conversations and replay them through a different account. A router that discards each exchange has nothing to replay. The same holds for an application that keeps its history but always continues it through the original account. Revisit the item if you later start sending saved conversations through another account.